How many screened inventions a company is willing to file on affects what a first-pass screen recommends. One company files everything that passes, another files only the best few, and a third files only what the business needs to protect. Anthropic's ip-legal plugin labels these aggressive, selective and minimal, respectively. Together they are the options for filing budget posture, a practice-profile item that the invention-intake skill in the claude-for-legal repository uses to shape its recommendation.